Before trusting any forecast, a family office investment officer wants to see how a company's sales, profitability and cash have behaved in the past. In a report built under Task 5 of the initiating-coverage skill, from the equity-research plugin in Anthropic's anthropics/financial-services repository, that material is the Historical Financial Analysis section. It comes first in the Financial Analysis part on pages 18-30 and runs 1,200-1,800 words. The section covers five topics: revenue trends and drivers, margin evolution, cash flow analysis, key metrics trajectory and historical context. Her question about sales is answered under revenue trends and drivers, profitability under margin evolution, and cash under cash flow analysis. The Projection Assumptions section follows it, so she can read the record and then the forecast reasoning in order.